**Q: How can I show something like "waiting" and then "received" next to what a user types into a Claude Managed Agents session? First time using this, TypeScript.**

Watch the `processed_at` field on the session's event stream. For a `user.message`, it is `null` while the event is queued behind earlier ones and becomes an ISO 8601 timestamp once the agent processes it.

```ts
for await (const event of stream) {
  if (event.type === 'user.message') {
    if (event.processed_at == null) onQueued(event.id)
    else onProcessed(event.id, event.processed_at)
  }
}
```

`stream` comes from `client.beta.sessions.events.stream(session.id)`, and `onQueued` and `onProcessed` are your own UI callbacks. The field can drive pending-to-acknowledged state for anything you send. Note that `user.define_outcome`, `user.custom_tool_result` and `user.tool_result` arrive with it already populated, so mark those acknowledged on first sighting.